**Reviewing a PR that moves the Go SDK to 1.68.0. Any Files risk?**

*Our service still paginates through `client.Beta.Files` using the old list fields.*

Hold the upgrade until that code is migrated. Go 1.68.0 is the release where the Claude SDK's beta Files namespace changed, and Java's equivalent is 2.59.0. Before it, the beta types match the shapes returned with `files-api-2025-04-14`, including a list response of `{ data, has_more, first_id, last_id }`. From that release on, the namespace stops sending the header, and its `Beta`-prefixed types follow the stable shapes, where a list is `{ data, next_page }`.

Code that depends on the old types should stay on an earlier release until you migrate off them. Migrating means calling `client.Files` and paginating with `page` and `next_page`.